**Five mistaken beliefs about Claude's Rate Limits API**

The Rate Limits API is the part of Claude Platform's Admin API that reads organization and workspace limits and writes workspace overrides, which are values stored for a single workspace.

**"An admin key can raise the organization's limits."** It can't through this API, and higher organization limits have to be requested. Only workspace limits are editable, either with the Set Workspace Rate Limits endpoint (not available on Claude Platform on AWS) or on the Claude Console's Rate limits page, by choosing the workspace in the **Workspace** dropdown menu and clicking **Edit** next to a model.

**"A too-high override will be refused."** It is accepted and stored. With an override of 5,000 `requests_per_minute` and an `org_limit` of 4,000, the enforced value is 4,000, the lower of the pair.

**"Anything I can list, I can set."** List responses can include `enqueued_batch_requests`, but sending it returns a 400 error. A `batch` group lets you set `requests_per_minute` and nothing else.

**"An empty result for `group_type=files` means a typo."** `files`, `skills`, and `token_count` are valid filter values alongside `model_group`, `batch`, and `web_search`. They return an empty `data` list on both list endpoints, which don't report limits for the Files API, the Skills API, or the Token Counting API.

**"A missing group always means the same thing."** In the default workspace listing, which shows only overrides, it means that the workspace inherits the organization-level limit. With `include_inherited=true`, it means that the group doesn't apply to the workspace or the organization has no limit set for it.